Adapting a mobile Android app for Meta VR raises questions of input adaptation, panel layout and design requirements. A coding agent can get guidance on those three topics from a skill written for moving existing Android 2D apps over to Meta VR and Horizon OS. That skill is named `hz-android-2d-porting`, and it comes with the Meta VR plugin in the Claude marketplace.